**Troubleshooting: an endpoint needs JSON fields, but the Claude request sends no schema**

**Symptom.** A service calls the Claude API, describes the desired response body only in the prompt, and passes Claude's answer to code that expects particular JSON fields.

**Fix.** Switch to structured outputs. With this feature, the developer attaches a JSON schema to the request and Claude's response conforms to that schema. It is the feature to choose whenever the answer has to take the form of an API response body. In the Anthropic Python SDK, the schema is a Pydantic class passed to `client.messages.parse`:

```python
from pydantic import BaseModel

client = Anthropic()


class APIError(BaseModel):
    code: str
    detail: str


response = client.messages.parse(
    model="claude-sonnet-5-6",
    max_tokens=1024,
    output_format=APIError,
    messages=[{"role": "user", "content": "Describe an invalid email error."}],
)

print(response.parsed_output)
```

**Checks after the change**

1. *Where the result is read.* Once `output_format` is set, the parsed value is found in `response.parsed_output`.
2. *The model ID.* Among Sonnet models, structured outputs work with `claude-sonnet-5-6`, `claude-sonnet-5-5`, `claude-sonnet-5` and `claude-sonnet-4-6`. Among Haiku models, they work with `claude-haiku-5-5` and `claude-haiku-4-5-20251001`. The second Haiku ID includes its date suffix.
3. *The platform.* The feature has stable status on the Claude API, Claude Platform on AWS, Amazon Bedrock, Amazon Bedrock (bedrock-runtime), Microsoft Foundry, and Claude Models on Google Cloud in both its Anthropic managed and Google managed forms.